**The Claude OAuth revocation endpoint just sent back JSON where `error` was an object. My code expected a string. How should I handle these?**

Go by the HTTP status. Some refusals from the revocation endpoint of Claude Platform OAuth (beta) give you only a status to act on. The body might not be JSON, and when it is, `error` holds an object.

- `400`: a parameter exceeds its length limit. Fix the request instead of retrying.
- `429`: your IP address sent too many failed requests. Retry with backoff.
- `500`: `auth.claude.com` couldn't process the request. Retry with backoff, and contact Anthropic support or your account team if it continues.
- `501`: Anthropic has turned the endpoint off. Don't retry; contact support or your account team.

A `503` (unfinished request) also calls for a retry with backoff, using a new client assertion.